**Fields of a session thread object**

*I'm defining a type for the items that come back when I list threads in a Claude Managed Agents session. What does one look like, and where should I expect nulls?*

In the example response for List Session Threads (`GET /v1/sessions/{session_id}/threads`, Claude API beta), each item in `data` has `type: "session_thread"` and an `id` that starts with `sthr_`, such as `sthr_011CZkZVWa6oJjw1rgXZpnBt`.

The other fields are `agent`, `archived_at`, `created_at`, `parent_thread_id`, `session_id`, `stats`, `status`, `updated_at`, `usage` and `workflow_run_id`. The `session_id` value uses the `sesn_` prefix. `agent`, `stats` and `usage` are nested objects, and the timestamps look like `"2026-03-15T10:00:00Z"`.

Three fields can be null, and all three are null in that example: `archived_at`, `parent_thread_id` and `workflow_run_id`. Make at least those nullable in your type.